`version` is a field on a skill reference, which is an entry in a Claude Managed Agents agent's `skills` array. It accepts `"latest"` or a specific version number. The field is optional, and leaving it out gives `"latest"`. It applies to Anthropic's pre-built skills as well as to custom skills. These two Python entries therefore mean the same thing:

```python
{"type": "anthropic", "skill_id": "xlsx"}
{"type": "anthropic", "skill_id": "xlsx", "version": "latest"}
```